Claude Tag is set up in three steps: a team adds @Claude to a Slack channel where its context lives, adds connectors to the tools it uses, and then assigns and steers tasks together. Anthropic's Claude Tag guide for startups, dated November 13, 2026, says this arrangement suits startups in many ways, since they frequently work at a fast pace with lean teams whose members wear many hats.